**Handover notes for the new owner of a shared Claude API proxy**

Several product teams reach Claude Fable 5.1 and Claude Sonnet 5.6 through this proxy. Both models have preserved thinking: when the system prompt, tools or an earlier message changes, the thinking after it can become invalid, and the request fails the prefix check, possibly with a 400 error. Expect these requests.

**"Can the proxy swallow those 400s?"** Decline. We handle conversations that belong to others, and anything we rewrite alters a history that the team may be unable to see or correct. The error must surface on their side.

**"Can you merge system messages into one prompt?"** Decline this too. Teams send `role: "system"` messages mid-conversation to update instructions. Lifting one into the top-level `system` field invalidates the thinking that the conversation already holds, so each stays where it was sent.

**"Can we prune the allowlist?"** The proxy admits only known fields. Keep `thinking.block_binding`, and keep `thinking-binding-controls-2026-08-01` among the betas accepted in the `anthropic-beta` header. Teams need the pair to select `"drop_block"`, which is the alternative to removing thinking themselves after they summarize or cut older turns.

**"Can we link to the live price sheet?"** The API compares the bytes it fetches from a file URL, and that sheet is overwritten at the same address. A file whose content can change should be sent as a `file_id` or as base64. Advise teams to choose one of these on the conversation's first request rather than switching later.